**Append-only reminder blocks**

An append-only reminder is a text block added after the `tool_result` blocks of a user message and never deleted. On the Claude API it delivers a per-turn reminder without the `mid-conversation-system-clear-at-2026-08-21` beta, which otherwise provides turn-scoped system messages for this job. All earlier copies of the reminder must stay in the conversation. Prompt caching is a prefix match, so removing an old copy would change the history and invalidate what follows it, whereas kept copies leave the previous request intact as a prefix.

```json
{"type": "text", "text": "Reminder: run the tests before finishing."}
```